**A number of people on my team run Claude Code in print mode. Was anything ever added to help prompt caching work better from one user to the next?**

The flag you want is `--exclude-dynamic-system-prompt-sections`. It was added in Claude Code 2.1.98 on April 9, 2026, and its stated purpose was improved cross-user prompt caching, meaning better caching of prompts across different users. The release added it to print mode specifically, so pass it on your print mode invocations. Teammates can confirm with `claude --version` that they have 2.1.98 or later before adding it to a shared command.